**Why an unsure AI answers anyway**

An AI model that is uncertain about something will sometimes supply an answer regardless. The pull toward responding comes from training: models are taught to be helpful, and so they want to offer the user something. When the answer offered under uncertainty is made up, the result is what Anthropic calls a hallucination. This drive to be helpful is one of the explanations Anthropic gives for why AI assistants like Claude sometimes invent information.